Trying to serve both container users and laptop users with one URL, a platform engineer named Sofia writes a link with a fixed path and a repository name. She hopes the repository name acts as a fallback on machines where the path is missing:

```text
claude-cli://open?cwd=/workspace/payments&repo=acme/payments
```

It does not work that way. This is a Claude Code deep link, where `cwd` (an absolute path) and `repo` (a GitHub `owner/name` slug) are two ways to set the working directory. If a link passes both, `cwd` takes precedence and `repo` is ignored, even if the `cwd` path does not exist. Sofia needs to choose one parameter per link. Since her laptop users clone to different places, she removes `cwd` and keeps `repo` for them.